**What are `fast_itpmca` and `fast_otpm`? They appear in our rate limit listing, and I can't decode the names.**

They are the fast mode limiter types in Claude Platform's Rate Limits API. `fast_itpmca` is input tokens per minute, cache-aware, and `fast_otpm` is output tokens per minute. The Set Workspace Rate Limits endpoint accepts them on a `model_group`, provided the list endpoints show those limits for your organization. Yours does, so you can override them per workspace. With the Python SDK and an Admin API key:

```python
client = anthropic.Anthropic()

entry = client.organization.workspaces.rate_limits.update(
    "rlt_01NwFawrTvAijwqn8AjKVBPS",
    workspace_id="wrkspc_01JwQvzr7rXLA5AGx3HKfFUJ",
    limits=[{"type": "fast_otpm", "value": 50000}],
)
```

Substitute your own IDs, since they differ among organizations. Setting workspace limits isn't available on Claude Platform on AWS.